"Claude Code Live," an on-demand technical webinar from Anthropic, lists three things that viewers will learn. The first is the origin story and development process behind Claude Code. The second is best practices for integrating Claude Code into existing development workflows. The third is a live demonstration showing Claude Code working with real-world codebases. These three topics match the webinar's full title, "Claude Code Live: Origin story, live demos, & best practices."